**Code review: a gcloud script for a Claude Enterprise CMEK key**

A pull request adds this script to prepare a customer-managed encryption key (CMEK) in Google Cloud KMS. The key ring exists already.

```bash
gcloud kms keys create shop-key \
  --project=shop-main \
  --location=us-central1 \
  --keyring=shop-ring \
  --purpose=encryption

gcloud kms keys add-iam-policy-binding shop-key \
  --project=shop-main \
  --location=us-central1 \
  --keyring=shop-ring \
  --member="serviceAccount:anthropic-cmek-client-us@gcp-anthropic-cmek-clients.iam.gserviceaccount.com" \
  --role=roles/cloudkms.cryptoKeyEncrypterDecrypter
```

**Missing label (blocking).** The create command sets no organization label, and verification in Claude fails without one. Add `--labels=anthropic-org-<ORGANIZATION_UUID>=true`, replacing the placeholder with the Anthropic organization ID in lowercase. That ID is the bare UUID, so remove `org_` from the front. On claude.ai you can copy it from **Organization settings**, on the **Organization and access** page. The Claude Console shows it under Organization settings too.

**Protection level (recommended change).** With no `--protection-level=hsm` flag, this command makes a software-protected key. That option is permitted, but Anthropic strongly recommends HSM, so I would add the flag.

**Second role (blocking).** The binding command must run twice. The script grants encrypt and decrypt access and leaves out the viewer role. Append this:

```bash
gcloud kms keys add-iam-policy-binding shop-key \
  --project=shop-main \
  --location=us-central1 \
  --keyring=shop-ring \
  --member="serviceAccount:anthropic-cmek-client-us@gcp-anthropic-cmek-clients.iam.gserviceaccount.com" \
  --role=roles/cloudkms.viewer
```

**What is already correct.** The member matches Anthropic's CMEK service account exactly. Keep it, and never swap in an address that arrives by email or chat. The binding also targets the key itself, which is the proper scope, since these roles don't belong on the key ring or the project.